When Anthropic's code migration kit was first dogfooded, the target was toml 0.10.2, the MIT-licensed PyPI library by uiri and contributors, which was analyzed but never vendored, and the destination language was TypeScript. The migration's inventory rows were audited, and the notes from the pass called "skeptic round 1" were kept as a run artifact. They sit in the GitHub repository anthropics/code-migration-kit-with-claude-code at the path `examples/run1-toml/audit-notes.md`.